**A bad review followed by silence**

Some customers state their complaint in a negative review and then stop ordering. Because they named the problem and still left, they belong first on an owner's list of quiet customers, whether their past value was high or low. Claude is told to place them there by the review-reputation skill, one of the skills in Anthropic's Small Business plugin, even though other names on the list are ordered by past value.